Two months after Daniel connected Claude Code to Google Cloud, his department moved to a new project. His first idea is to hunt through configuration files for the old project ID and edit it by hand.

Claude Code has a command for this. On Claude Models on Google Cloud (Google managed), he types:

```
/setup-vertex
```

The command reopens the Google Vertex AI wizard that he followed at first login. Google Vertex AI is the label Claude Code still uses for Google Cloud's Agent Platform. In the wizard he can change four things: his model pins (the models he has fixed for Claude Code to use), the project, the region and the credentials. Daniel enters the new project ID and then runs `/status` to confirm that the GCP project line shows it. Had he changed the region too, he would verify that his models are available there.